**Can't I just tell Claude to "connect" my tool and have it pull in everything?**

The build-connector skill in Anthropic's Small Business plugin tells Claude to build only what was scoped, whatever the build path. It contrasts two requests:

```
Bad:  Connect ServiceTrade.
Good: Pull open work orders daily, with customer, description, and assignee,
      so they appear in the morning brief.
```

The skill calls the first a project with no definition of done. The second is "buildable this afternoon" and testable against a known answer. More endpoints can be added when something needs them. Building the whole API surface up front means securing and maintaining code that nothing uses.